An editor doing a last cleanup of a Phase 2 protocol finds several italic paragraphs still in place, some with footnotes. One sits under a heading that otherwise has no content, and she wonders whether someone forgot to write that part.

The draft was built on the clinical trial protocol template in the clinical-trial-protocol skill of Anthropic's anthropics/healthcare repository. In that template, italics mark instruction/explanatory text, which describes the content to include and notes when a section should be left blank. Many headings carry the instruction "*No text is to be entered in this section; rather it should be included under the relevant subheadings below.*"

A heading with that line is empty on purpose, and its content belongs under the subheadings. The template says that instruction/explanatory text should be deleted along with its footnotes, so the editor removes both.